**Changing model, effort, user ID or progress output in the latency notebook**

With nothing configured, the Claude Cookbook's Python recipe "Multi-agent teams under latency pressure and budgets" runs all agents on `claude-fable-5-1` at `xhigh` effort and prints a progress line every 30 seconds. Swapping the whole team's model means setting `COOKBOOK_MODEL` in the environment. Moving effort to `low`, `medium`, `high` or `max` is done through `COOKBOOK_EFFORT`. Sending a `metadata.user_id` value requires the optional `COOKBOOK_USER_ID`. Progress output is controlled in code instead, and silencing it looks like this:

```python
PROGRESS_EVERY = None
```